**The Artifact tool in Claude Code 2.1.327**

The Artifact tool in Claude Code began refusing calls once settings turn Artifacts off, including in sessions already running, in version 2.1.327 (November 17, 2026). Two further changes applied to organizations that require approval of each new artifact. An artifact that only a plugin created or allowed could be refused. Sessions with nobody to ask refused a new artifact at once, without showing a permission prompt.